**`sandbox_egress_restricted` on Create Service Account (Claude API, beta)**

`sandbox_egress_restricted` is an error code that the beta Claude API endpoint `POST /v1/organizations/service_accounts` can return while creating a service account, a named non-human workload identity in an organization. It comes with HTTP status 403. The code appears in the response body as the value of `error.details.error_code`. Like any other method, this endpoint can also return the Claude API's general HTTP errors.